**Q: I'm new to this. Is `confirm` optional on the computer toolset, and if I leave it out, does the SDK still prompt for risky clicks by default?**

It is optional only in some setups, and there is no default prompt. `confirm` is the approval callback of the Anthropic Python SDK's computer toolset, which you build by subclassing the beta class `BetaAbstractComputerToolset20260801`. As long as any of the keyboard tools `type`, `key` or `hold_key` is enabled, the constructor insists on receiving one. With all three disabled you may omit it, but then no call is ever put to anyone for approval, and that includes clicks. Going without it also leaves a keyboard path ungated, since the `text` of a click, scroll or drag still reaches your driver and can press keys.